**Nine of nine support-desk chains had an eval task**

All nine production chains of subagents in the support-desk example of Anthropic's single-agent-loop-kit were covered by an eval task, according to the as-tool plan of 2026-10-09. Task t12 covered `diagnostics -> orders -> shipping`, checking the diagnostics error code at the start and a delivery ETA at the finish. Only shipping holds that ETA, and reaching it depends on the tracking id from orders making it through the handoff. The coverage check came from running:

```
chain_coverage.py --exclude router
```